**Headers stay out, credential names go in**

When Claude, working in Slack through Claude Tag, sends a request via a self-hosted Agent Proxy, Anthropic can record whether it allowed or refused it, why it refused, when, and to which host. The record names the credential and rule that applied and identifies the session, its Slack threads, the members posting in them, and the owning and starting Claude accounts. A check on a single request adds the method and path, minus the query string. No headers are stored. This record, a network event, can exist for allowed requests and most refused ones.